Keeping the prompt cache while swapping Claude's tools mid-run rules out assigning a new value to `runner.Params.Tools` in the Anthropic Go SDK tool runner. By default the runner holds its conversation in a message thread, where that field is fixed between turns. With `DisableThread: true` the field can be changed, but the change invalidates the cache for the entire conversation. The cache-preserving approach leaves the field untouched and announces the change through a message with `role: "system"`. Four runner methods do this, provided requests include the `inline-tools-2026-09-15` beta: `AddTools`, `AddToolParams`, `RemoveTools` and `RemoveToolsByNames`.

```go
runner.RemoveTools(dbQueryTool)
```